**Rust and the other Anthropic SDKs compared for EFS storage requests**

Customer-owned storage is a feature of Enterprise Frontier Safeguards (EFS, in beta) that holds a workspace's Sealed Safety Data in a bucket you own. You can script it through the Admin API, and the Anthropic SDKs mostly behave alike there. Rust differs from Java, PHP and Ruby in two places.

| Topic | Java, PHP, Ruby | Rust |
|---|---|---|
| Credential | `ANTHROPIC_AUTH_TOKEN` set, `ANTHROPIC_API_KEY` unset | Same |
| 401 error | Get a new token | Same |
| Reason for a refusal | `error.details.error_code` in the error's text | `error_code()` on the API error |

**What is shared.** Put your `org:admin` access token in `ANTHROPIC_AUTH_TOKEN`. Remove `ANTHROPIC_API_KEY` from the environment, since an SDK that sees both variables sends the API key. The token does not last long, so replace it when a request comes back with a 401.

**First difference: enabling the methods.** The Rust SDK's Admin API methods have to be switched on with a Cargo feature:

```bash
cargo add anthropic --features admin
```

**Second difference: reading errors.** When the API refuses a request, the SDK call fails. In Java, PHP and Ruby, the text of the resulting error contains the entire response body, and you find the reason at `error.details.error_code`. A Rust error's text does not include the body, so searching it for the code will not work. Call `error_code()` on the API error to get the value.